Developers working in TypeScript or Python received an SDK for Claude Code in the same release. Python users got started by running `pip install claude-code-sdk`, while TypeScript users imported `@anthropic-ai/claude-code`. Both SDKs came out in version 1.0.23 of Anthropic's terminal coding tool. The SDK name `total_cost_usd` dates from just before that: Claude Code 1.0.22 renamed `total_cost` to it.